**Q: I'd love to let users snap a photo or record audio in my MCP App from their phones. Does that work on both iOS and Android in Claude?**

Only on iOS, and with conditions. In Claude on Android, MCP Apps get no access to the camera, the microphone, or location.

In Claude on iOS, your app has to request the camera or the microphone in `_meta.ui.permissions`, and it can use the requested one once the user allows it. There's an exception: a view that Claude allows to embed a site can use neither the camera nor the microphone. Write the feature so it handles a refusal, since Android users and iOS users who decline won't have capture.